Re-creating a deleted bucket with its old name may look like the quickest repair, but it's the wrong one for customer-owned Amazon S3 storage in the Enterprise Frontier Safeguards (EFS) beta. When a workspace has used the deleted bucket, its replacement should be set up as a separate bucket that is named differently. The old name stays off limits for as long as the Claude Console still lists the deleted bucket's storage destination.